**Empty parsed values and partial tool input from SDK helpers**

Two symptoms in the Claude Python and TypeScript SDKs can point to one structured outputs failure. In the first, `content` lacks a `text` block, leaving `parsed_output` as Python `None` or TypeScript `null`. In the second, the last block of a stream helper's final message is a `tool_use` block with unfinished `input`. Look at the stop reason before using either value. On models later than Claude 5.5, both can occur at `schema_enforcement_failed`.